Months after a supplier change, someone asks Luis, a procurement analyst, where the agreed terms came from. His notes state the decision, but finding the original message means searching chat and email for half an hour.

Entries written with Claude Cowork can carry their own trail. When Luis asks Claude to append a decision to the team's running log, his prompt lists what the entry should hold: "decision, owners, open questions, links back to the source messages." Each item is then tied to where it came from, either the thread permalink (the direct link to a chat thread) or the email chain saved in his Decisions/ folder. Every line in the entry ends up one click from the conversation that produced it, so Luis can answer the question by opening the link.